`model: <id>` is how the message of a model-related `not_found_error` (HTTP 404) begins on the Claude API, with the requested model ID in place of `<id>`. The API sends this one response in two situations: the ID matches no model at all, or it matches a real model that the organization cannot use. Nothing in the error separates the two, since the API does not reveal a model's existence to callers who cannot use it. `GET /v1/models` shows what the organization can use.